A material change to a Model Context Protocol (MCP) Specification Enhancement Proposal (SEP) while the Core Maintainers are voting sends the proposal back to review. Any votes already cast applied to the earlier revision and are not transferred to the new one. The revision under vote is written down, along with the list of eligible voters, in the SEP's voting record.